Typing a coworker's address into a Claude artifact's Share menu on a Team or Enterprise plan adds them to the artifact directly when they belong to your organization. For other people, you send an invitation, a beta feature: enter the address, pick the Invite option displaying it, set "Their access" to "Viewer," "Commenter," or "Editor," then click "Invite." The address goes in the top field you see after clicking "Share," named "Add people," or "Invite people by email" on Pro, Max, and Ultra plans.